Before her marketing team installs anything new, Priya, who leads operations at a regional gym chain, likes to know who built it. A colleague has asked to add a social scheduling plugin to Claude, and Priya wants to see what the listing says about the developer.

On the Claude marketplace page for Metricool Social Media Management, the developer tier reads "Verified," and the maker is given as Metricool Software S.L. The page explains the label: "Verified plugins come from developers whose identity Anthropic has verified." The tier is therefore a statement about the developer's identity. Priya can note for her colleague that Anthropic has verified who makes the plugin, whose skills for scheduling posts, reviewing 30 days of results and finding posting times work through the Metricool connector and the user's Metricool sign-in.